The Message Batches API on Claude Platform is exempt from ramp limits, the caps on how fast an organization's token usage on a model can grow. It has a separate set of rate limits, and all models share them. The set includes a requests per minute (RPM) limit to all API endpoints. It also includes a limit on the number of batch requests, the individual parts of a Message Batch, that can be in the processing queue simultaneously.